An online bookstore tests its customer-support agent on a single machine with Docker Compose and runs production on a Kubernetes cluster. A new hire is asked to change the log level in both places and can't tell which file to open.

A self-hosted Claude Managed Agents server reads its settings from one YAML file, and the location of that file depends on the deployment method:

- **Docker Compose:** the file is `compose.config.yaml`. It sits beside `docker-compose.yml` in the extracted archive.
- **Kubernetes:** the file is the `server.config` value of the server Helm chart, and it is edited in your values file.

So the new hire edits `compose.config.yaml` for the test machine. For production, she opens the team's Helm values file and changes the setting inside the `server.config` value.